**Queued and Failed in the Activity tab (Claude Code self-hosted environments)**

**Queued** and **Failed** are the statuses a session shows in the environment's **Activity** tab after a failure of the `spawn-runner` hook, the script that starts one on-demand runner per spawn request. **Queued** appears while the session backs off, and **Failed** appears once it is blocked. Expanding the session in either state reveals the spawn error, which is the last 512 characters of the hook's stderr. Have the hook write an actionable error there and never a secret. Self-hosted environments are in public beta on Team and Enterprise plans.